A good inventory, automated rotation of certificates and keys, and a fast and safe path to production each shorten an organization's move to post-quantum cryptography. Anthropic Cybersecurity Lead Michael Moore lists these to show that the post-quantum work does not stand alone. In his account it relies on the other projects he describes in "Seven security projects for defenders to start now," published on December 18, 2026.